**Decision guide: fast mode, effort and adaptive thinking on Claude Opus models**

Three controls were easy to confuse in late May 2026. Fast mode speeds up output token generation at premium pricing. The effort parameter sets an effort level. Adaptive thinking governs whether the model reasons on a turn.

**If output speed is the need, choose a fast mode model.**

- Claude Opus 4.8: a research preview from May 28, 2026, offered on the Claude API and nowhere else.
- Claude Opus 4.7: a research preview from May 12, 2026. It took `speed: "fast"`, `model: "claude-opus-4-7"` and the `fast-mode-2026-02-01` beta header, under the same pricing, rate limits and waitlist access as Claude Opus 4.6 fast mode.
- Claude Opus 4.6: not a choice for new work. Its fast mode was deprecated on May 28, 2026, removal was set for approximately 30 days after launch, and the migration targets were the two models above.

**If simple turns spend too many thinking tokens, look at the model version.** With adaptive thinking enabled, Claude Opus 4.8 started reasoning only on turns that called for it and wasted fewer thinking tokens than Claude Opus 4.7 at an equal effort level.

**If no effort value is set, expect `high`.** That was the Claude Opus 4.8 launch default on all surfaces, including the Messages API and Claude Code.

**If the work happens in Claude Code, check the plan.** On May 28, 2026, Max plan users began defaulting to fast mode on Claude Opus 4.8. The same release widened Auto mode to more users for long-running tasks and introduced Workflows, a research preview for defining and running multistep agentic plans.